Listing every future branch by name seemed hopeless to the administrator of a language-learning website, since nobody knows in advance what agents will be asked to fix. She also wanted `main` kept off limits. In self-hosted Claude Managed Agents, the `git.allowed_push_refs` setting lists where agents can push, and an entry that ends in `/` covers every branch under it:

```yaml
git:
  allowed_hostnames:
    - github.com
  allowed_push_refs:
    - refs/heads/agent/
```

This entry allows a push to `agent/fix-tests` but not to `main`. Agents can force push to any allowed branch, and only the Git host can block that, so important branches need protection on the host.

If she later decides that agents should only read the code, she leaves `allowed_push_refs` out of the settings file, which gives agents read-only access.